Whether a rep's suggested meeting questions point toward a particular product depends on one input: a description, from the user, of the product or service being sold. With that description, the questions link the prospect's priorities to the offering. Without it, they still rest on the prospect's strategic themes, while the solution framing is kept generic. The S&P Global plugin's tear-sheet skill gives Claude this rule for the Conversation Starters in its Sales / Business Development template.